**`client.beta.compliance.review.items.retrieve` (Anthropic Python SDK, beta)**

`client.beta.compliance.review.items.retrieve(item_id)` fetches one compliance review item by its ID. It issues GET /v1/compliance/review/items/{item_id}, placing the `item_id` argument in the URL path, and returns a `BetaComplianceReviewItem`. The `items` resource sits in the SDK's `beta` namespace and has only this method, so there is no `list` method for items.

```python
# client is an Anthropic Python SDK client
item = client.beta.compliance.review.items.retrieve(item_id)
# -> BetaComplianceReviewItem
```